When someone types "any update?" in an incident thread, Anthropic's On-Call Kit has Claude treat it as a question, which leaves the clock tracking the thread's quiet time running. Ambiguous status text gets similar handling. A line that can't be parsed, a note saying "duplicate of INC-…", or "Mitigated?" ending in a question mark leaves Claude's report as it was, since missing evidence is never grounds for moving state. The kit's ONCALL.md policy template gathers these cases under the heading "No verdict is a verdict."